**Where the permissions for Enterprise Frontier Safeguards setup come from**

Whoever configures Enterprise Frontier Safeguards (EFS, in beta) on Claude Platform on AWS works in the Claude Console, opened from the AWS Console. The IAM principal used to sign in determines what that person can do, and its permissions fall into three families.

The first family is the set of `aws-external-anthropic` actions. Eight of them, used when adding cloud resources and turning on EFS for a workspace, appear on the "IAM actions for Claude Platform on AWS" page: `AssumeConsole`, `CreateWorkspace`, `ListWorkspaces`, `GetWorkspace`, `UpdateWorkspace`, `RegisterKey`, `ListKeys` and `GetKey`. Ten more cover storage, approved programs, workspace policy and compliance. That page might not list those ten, yet a custom policy has to allow them on `Resource: "*"`. Two of them get a bucket into service: `RegisterAccountExternalStorage` lets the principal connect a storage destination, and `ActivateAccountExternalStorage` lets it run **Test setup**, which must pass before workspaces can use the bucket.

The second family belongs to AWS STS and has two members, `sts:GetWebIdentityToken` and `sts:TagGetWebIdentityToken`. A principal with the `AnthropicFullAccess` policy already holds both, together with the permission to set up storage. A principal governed by a policy of your own needs the storage actions and both STS actions granted explicitly.

The third family applies only when you encrypt a workspace with your own AWS KMS key, called a customer-managed key. That key is optional, and a workspace without one uses an Anthropic-managed key. To attach one, the principal also needs the KMS permissions for that particular key, in addition to everything above. Attaching a key is permanent.